**Q: iOS MCP client here. I've always used WkWebView for in-app pages, so I figured it's fine for elicitation links too. Right?**

Not for this. The Model Context Protocol 2026-07-28 specification names WkWebView as unsuitable and SFSafariViewController as a good choice on iOS for URL mode elicitation, the mode in which a server sends the user to an external page.

The underlying requirement covers every client: it MUST open the server-provided URL in a secure manner that doesn't enable the client or the LLM to inspect the page content or the user's inputs. URL mode exists for sensitive interactions that must not pass through the MCP client. The user's explicit consent is also required before the URL is opened.